By week 4-6 of an AI pilot, measurable efficiency gains typically start to show, following an opening 2-3 weeks in which users onboard and adjust to the tool. Quality improvements and adoption patterns take longer, becoming clear by week 8-10. A total length of 8-12 weeks allows meaningful patterns to appear without losing momentum, and most successful pilots fall in that range. The timeline comes from Anthropic's Enterprise AI Transformation Guide.